**Context editing with Resumable Messages**

Context editing on the Claude API follows a specific rule when Resumable Messages, the beta for pausing and continuing a turn (header `resumption-2026-10-08`), is enabled. A request that carries an `available` resumption token repeats the edits made earlier. It makes new edits only after a server tool result, meaning the result of a tool call that the API itself runs.